The `cited_text` field, which holds the passage quoted in a Claude API citation, is excluded from output token counts. This affects cost when you compare the citations feature with a prompt-based design. If your current prompt tells Claude to output direct quotes from a document, moving to citations might save money. The saving is a possibility and not a guarantee, and enabling citations does add slightly to input tokens because of system prompt additions and document chunking.